Whether the Claude sidebar still shows an Artifacts row depends on both the plan and the app. According to the Claude changelog entry of December 14, 2026, the row remains for Team and Enterprise plans and in the mobile apps. An individual user on Free, Pro, Max, or Ultra who opens Claude on the web or in Claude Desktop instead finds a row that gathers chats and artifacts in one place, called Your library.